**Two bookmarks for a chat bot's final message**

An insurance brokerage's internal chat bot walks engineers through swapping secrets. Its last message says "now remove the old one", and engineers keep asking where. The brokerage has both a Claude Console organization and a Claude Enterprise organization, so the bot needs two addresses.

The secrets are Admin API keys, the credentials that let a program manage and report on an organization. The page for deleting a replaced key depends on the key's kind:

| Kind of key | Delete it at |
| --- | --- |
| Console Admin API key | https://platform.claude.com/keys/admin-keys |
| Enterprise Admin API key | https://claude.ai/admin-settings/api-access |

The first address opens the **Admin keys** page in the Claude Console. The second opens the API settings page in claude.ai, listed as **API** under **Organization settings**. The bot should send either link only after the program runs on the new key and its calls succeed.